Models running the preserved-thinking check, a comparison of the conversation as sent, change how a Claude API agent loop is kept small. Tool results and images should be sized before the first request that carries them, and later clearing should use server-side edits (context editing or compaction). Two client-side options stay valid. One is a compaction into a single summary message that replays nothing earlier. The other is a prune after which the client drops every later thinking block, giving up that reasoning.